**Managed Agents additions in the Anthropic Go SDK, October to November 2026**

*I run Managed Agents from Go. Which releases brought multiagent setup, execution identity and the limit-reached session errors?*

Each arrived in a different Anthropic Go SDK release:

- Version 1.79.0 (2026-10-07) added `url_sources` to the Managed Agents `web_fetch` tool config.
- Version 1.80.0 (2026-10-09) brought workflows, multiagent configuration and filtering by thread status.
- Version 1.81.0 (2026-10-14) put `execution_identity` on Managed Agents agents.
- Version 2.5.0 (2026-11-02) introduced two session error types, `tool_use_limit_reached_error` and `compaction_limit_reached_error`.

To have all of them, use 2.5.0 or later. Coming from 1.x, that move passes through 2.0.0 (2026-10-21), a release with a breaking change for API version 2026-10-21.